**Q: My understanding is that binder-gauntlet wants the pass rule fixed before I see any results. Correct?**

Correct. Check A4 of binder-gauntlet, the binder-validation skill in Anthropic's anthropics/life-sciences repository, tells Claude to state a consensus rule before looking and then apply it uniformly to the designs. The skill's example rule reads: "every independent predictor you ran — at least one, held back from selection — reproduces the designed pose at DockQ ≥ 0.49 and its interface confidence is in the range of the positive controls". DockQ there measures agreement between the predicted complex and the designed pose.

A4 carries one warning that Claude should note: once the check has been used for selection, it is no longer an independent check.